**Error reporting in the Claude Code CLI**

Error reporting in the Claude Code CLI depends on where the CLI sends its model requests. The CLI turns it off whenever those requests go to any endpoint other than Anthropic's first-party API. Amazon Bedrock is one such endpoint, and a custom address given in the `ANTHROPIC_BASE_URL` environment variable is another. The CLI also disables error reporting while it's signed in to a Claude apps gateway.